While reviewing a client's lending contract, a freelance consultant finds a record type with many fields, several of them large numbers. The record spreads across more paid storage than the client would like, and she wonders what a coding agent could do about it.

The Solidity Workbench plugin in the Claude marketplace includes a skill named `storage-optimizer` for this problem. Per its listing, the skill reduces the storage a Solidity contract pays for by packing struct fields into fewer 256-bit slots. A struct is the record type that groups those fields, and a slot is the unit of storage they occupy.

Packing that keeps values exact may not save enough. For that case, the listing says the skill quantizes `uint256` values, the large number fields, with `uint-quantization-lib`. The condition matters for her review: the listing describes quantization as applying where exact packing is not enough.